**Pulling the cost code out of each row in Python**

To label every cost figure with its code, a script walks the rows that `client.beta.organization.analytics.cost.list` returns for `group_by=["tags.claude_apps[cost_code]"]`, a beta Usage and Cost Analytics API grouping for eligible Claude Enterprise organizations:

```python
for row in rows:
    tags = row.group.tags or {}
    cost_code = tags.get("claude_apps", {}).get("cost_code")
    print(f"{cost_code}: {row.cost.amount} cents")
```

The two `get` calls step through `claude_apps` and then the tag key, mirroring `{ "tags": { "claude_apps": { "cost_code": "CC-4410" } } }`, which is the shape of the row's `group`.